A completed practice profile for Anthropic's commercial-legal plugin may sit in the cache location, `~/.claude/plugins/cache/claude-for-legal/commercial-legal/*/CLAUDE.md`, while the config location, `~/.claude/plugins/config/claude-for-legal/commercial-legal/CLAUDE.md`, has none. Provided the cached file is filled in and free of `[PLACEHOLDER]` markers, Claude is to copy it across and let the user see what moved. This is the migration step of the cold-start-interview skill in the anthropics/claude-for-legal repository.